Claude Console's Data retention page, at https://platform.claude.com/data-controls/retention, lets an organization admin confirm the settings behind separated zero data retention (ZDR) traffic. If a dropdown menu appears at the top, the admin selects each workspace in it. The workspace for ineligible end customers (your company's customers) should show standard (30-day) data retention, and the one for eligible end customers should not. A wrong setting returns no error. Contact your account team if the eligible workspace has standard retention.